`guzzlehttp/guzzle:^7` is the second package in the Composer command that prepares a PHP project for the Claude API. It installs Guzzle version 7 alongside `anthropic-ai/sdk`, the Anthropic PHP SDK. With both in place, the quickstart script opens by requiring `vendor/autoload.php` and then imports three SDK classes: `Anthropic\Client`, `Anthropic\Messages\Model` and `Anthropic\Messages\TextBlock`.

```bash
composer require "anthropic-ai/sdk" "guzzlehttp/guzzle:^7"
```

```php
<?php
require 'vendor/autoload.php';

use Anthropic\Client;
use Anthropic\Messages\Model;
use Anthropic\Messages\TextBlock;
```